"Read and Send iMessages" and "Read and Write Apple Notes" are extensions of Claude for Desktop on a Mac. Neither one is an iPhone integration. With them installed, Claude reads Messages threads and writes Apple Notes on the computer itself. Both are installed from Extensions in the Settings of the desktop app.